`event_data.oauth_app_id` appears on `platform_federated_authentication` activities in the Claude Compliance API feed (`GET /v1/compliance/activities`). That activity type covers both workload identities exchanging OIDC tokens and OAuth apps authenticating with a token from their identity provider. The field names the OAuth app the caller requested to authenticate as, with a value such as "clid_01HXZ4...". It is an optional string, and it is absent when the caller was not authenticating as an OAuth app.